# Decision guide: how `quote-build` fills an outside-processing line

In Anthropic's claude-for-manufacturing plugin, the `quote-build` skill can price an outside-processing line from a supplier's bid. The supplier-bid contract sets the rules, and most depend on the selection record, which is the record of the buyer's decision for a sourcing event. The questions below cover those rules.

**1. Does the bid have a selection record?**
If none exists, `quote-build` cites the bid as *a supplier quote, not awarded* and gives its date. The label "sourced" is withheld.

**2. Is the `decision` either `no_award` or `rebid`?**
Then no sourced line is created. The outside-processing line is left as it would have stood had the sourcing event never happened, and it states that the event is open.

**3. Does the record say `decision: award` for this line's operation?**
In that case the skill prices the line from the awarded break, a break being a quoted quantity with its price. The line cites five things: the supplier, `bid_ref`, `received_at`, `decided_by` and `decided_at`. The production lead time is passed on to the date check.

**4. Does the quote's quantity match an awarded break?**
When it matches none, the skill names the gap and asks the estimator which break applies. It does not interpolate a price between two breaks.

**5. Was the record written under an older `contract_version`?**
The skill reads whichever fields it knows. It treats the rest as absent, following the contracts README.

A recommendation from the `supplier-quote-request` skill never counts as a selection record. The buyer decides and that skill records the decision, so a recommended bid with no recorded decision falls under the first question.